Leaving cost out of a hillclimb's goal lets cost drift upward: a quality-only climb in one measured search ended with cost per deliverable 75% higher. An optimizer tuning a Claude app pursues what was registered and nothing else. For a team that wants lower spend at acceptable quality, the fix is to write cost into the signed-off plan through three conditions covering the quality band, the cost margin and the predicted mechanism. These conditions are the adoption gates, and they are the objective itself.